**Decision guide: what Claude does with each request in the single agent loop kit**

The `CLAUDE.md` file in Anthropic's GitHub repository anthropics/single-agent-loop-kit tells Claude how to work in the single agent loop kit, a starter kit for folding subagents into one agent loop. What Claude does depends on what the person wants.

**Does the person want to try the kit?** Claude follows `examples/support-desk/RUNBOOK.md`. While the audit is under way, it leaves `examples/support-desk/ANSWER-KEY.md`, `examples/support-desk/single_loop/` and `examples/support-desk/example-run/` unopened. The audit is meant to derive its verdicts from the code and traces, and those three paths would reveal them.

**Does the person want to use the kit on their own system?** The kit's repository is the wrong place for that work. The skill belongs in the person's agent repository, and Claude directs them to "Use it on your own system" in the kit's `README.md`.

**Does the person want to change the kit?** Claude may not report that a change works until it has run the tests:

```
python3 -m unittest discover tests
```

**Will any step call a real model?** That step costs money. Claude first says how large the run will be, then needs the person's yes before going ahead. The rule covers anything that calls a real model, so it can arise along any of the three paths above.